A tenant administrator setting up Claude for Government with a single active organization can handle per-person spend limits and product access without leaving the tenant setup wizard. That is because the wizard adds two extra steps in that case, named **Seat tiers** and **Products**. The condition is the count of active organizations: exactly one. If those two steps are missing from your wizard, check whether the tenant has several active organizations, since the work then moves to each organization's owner.